# Code review: a batch cleanup script for Claude Platform on AWS

A teammate submitted a shell script that deletes a finished Message Batch on Claude Platform on AWS and prints the ID of the deleted batch.

```bash
curl https://aws-external-anthropic.$AWS_REGION.api.aws/v1/messages/batches/$MESSAGE_BATCH_ID \
    -X DELETE \
    -H 'anthropic-version: 2026-10-21' \
    --aws-sigv4 "aws:amz:$AWS_REGION:aws-external-anthropic" \
    --user "$AWS_ACCESS_KEY_ID:$AWS_SECRET_ACCESS_KEY" \
    -H "x-amz-security-token: $AWS_SESSION_TOKEN" \
    -H "anthropic-workspace-id: $ANTHROPIC_AWS_WORKSPACE_ID" \
  | jq -r '.id'
```

**Signing: approved.** Claude Platform on AWS takes a SigV4-signed request. The `--aws-sigv4` value names the region and `aws-external-anthropic`, `--user` supplies the access key ID and secret access key, and the session token is sent in `x-amz-security-token`.

**Headers: approved.** Delete a Message Batch lists `anthropic-version` and `anthropic-workspace-id` as optional string headers. The script sends both.

**Field choice: change requested.** The response is a `DeletedMessageBatch` object, and its `id` field is deprecated. Read `message_batch_id` instead. The two always match, so the printed output stays the same after the edit:

```bash
  | jq -r '.message_batch_id'
```

**Suggestion: check the object type.** The object's `type` field names the deleted object type and is always `"message_batch_deleted"` for a Message Batch. Comparing against that string lets the script recognize a `DeletedMessageBatch` body before it prints anything.

**Question for the author.** Does the caller pass only batches that have finished processing? An in-progress batch has to be canceled before it can be deleted.